**Five misconceptions about Claude's computer use toolset**

Each correction below applies to `computer_toolset_20260801`, the client toolset on Claude Platform whose calls your own application executes.

*"I should define an input schema so I can tailor the actions."* No schema is written for this tool. It is schema-less: the schema lives inside Claude's model and can't be changed. An action that your environment lacks can be withheld through `configs`, for example `"zoom": { "enabled": false }`.

*"Every `left_click` comes with a coordinate."* The `coordinate` input is optional, and a call without it means clicking at the cursor's current position. A Python handler therefore uses `tool_input.get("coordinate")`. The `type` action is read directly, as `tool_input["text"]`.

*"An off-screen coordinate needs no special answer."* Coordinates outside the display bounds are a failure to report. Return a `tool_result` with `is_error: true`, `"toolset_name": "computer"` and a message that explains the problem. An action that fails to run gets the same treatment.

*"After one action in a batch fails, the others are still worth trying."* A batch action is several calls in one turn, and Claude planned the later ones assuming that the earlier ones succeeded. The first failure halts the batch. The remaining blocks are not run, and each is answered with `is_error: true` and the content `Not executed: an earlier computer action in this turn failed.`

*"My processing function handles whatever tools I declare."* A function that opens its loop with this filter sees computer calls only:

```python
if block.type != "tool_use" or block.toolset_name != "computer":
    continue
```

Calls to the bash tool, the text editor tool, the browser use tool or a custom tool are ignored by it. Declaring any of them next to the computer toolset means writing routing for their `tool_use` blocks as well.